A secondhand bookstore has 40,000 seller descriptions to turn into records with title, author, and condition. Nobody is waiting on that backlog, so cost matters most. The owner also wants to measure request sizes first, and later to show new listings filling in on screen.

Structured outputs on the Claude API, which make Claude's responses follow a schema, combine with a feature for each need:

* **Batch processing** handles structured outputs at scale with a 50 percent discount, which suits the backlog.
* **Token counting** reports token counts without compiling the schema. Compilation is the step the API performs on a JSON output schema before Claude runs.
* **Streaming** delivers the structured output in pieces, which suits the live listing screen.

For the record format, the developer puts the schema in `output_config.format`, the setting for JSON outputs.